**Reading a semantic search script line by line**

The Python script below uses the official `voyageai` package and the `voyage-4` model from Voyage AI by MongoDB to find the help-center article that best fits a customer's question.

```python
import numpy as np
import voyageai

vo = voyageai.Client()

documents = [
    "Reset your password from the account page.",
    "Orders ship within two business days.",
    "Gift cards never expire.",
]
query = "How long until my package is sent?"

doc_embds = vo.embed(documents, model="voyage-4", input_type="document").embeddings
query_embd = vo.embed([query], model="voyage-4", input_type="query").embeddings[0]

similarities = np.dot(doc_embds, query_embd)
retrieved_id = np.argmax(similarities)
print(documents[retrieved_id])
```

**The client line.** No credential appears because `voyageai.Client()` reads `VOYAGE_API_KEY` from the environment, where `export VOYAGE_API_KEY="<your model API key>"` placed it. Writing `voyageai.Client(api_key="<your model API key>")` is the explicit alternative.

**The two `embed` lines.** These are the first two of the three stages of retrieval. Each article becomes an embedding, a vector that represents its text, and then the question becomes one too. Articles are labeled `input_type="document"` while the question is labeled `input_type="query"`. The lone question is wrapped in a list, so `[0]` extracts its single vector.

**The NumPy lines.** Stage three is a nearest neighbor search, which selects the most relevant document by its distance from the query in the embedding space. Voyage AI normalizes its embeddings to length 1, and for such vectors the dot product and cosine similarity are the same number. One `np.dot` call therefore scores every article, and `np.argmax` returns the position of the highest score.